At a furniture retailer, a Claude-powered assistant answers questions about room photos and assembly manuals. The team stripped attachments from its eval traces and left only size notes, so nobody reviewing a failure can see which photo the model was looking at.

When hill-climbing on an eval (iterating on a Claude app against fixed test cases), each payload is saved as a separate sidecar file and referenced with markdown at the point in the turn where it appeared. An image uses this form:

```
![](<path from flow root>)
```

Anything else, such as a manual, gets a link. The report then shows a thumbnail, and the analyzer, the subagent that reads traces and proposes changes, can still open the real file. A bare placeholder like `<[binary: 12kB]>` is only a fallback for a payload that is not worth keeping.